An unrecognized frame type gets an `allow`: the Inference hooks protocol tells AI security servers to respond that way. For a Claude Enterprise organization adopting the beta file checks, this means a server not yet updated for file frames normally approves each file it is asked about. No **Failure handling** choice changes that outcome, including **Block the request**. The order that works is to add file frame rules to the server first and enable **Check files** afterward.